**Decision guide: what is fixed and what is open when starting an MCP server in C#**

A developer following the Model Context Protocol (MCP) weather server quickstart in C# faces a few early questions. Some have one answer, and others leave a choice.

**Which .NET version?** The minimum is fixed: the .NET 10 SDK or higher. Run `dotnet --version` to verify the installation before going further.

**Command line or wizard?** Either works. From a terminal, run `mkdir weather`, `cd weather` and `dotnet new console`. A developer who prefers a graphical start can create the C# application with the Visual Studio project wizard instead.

**Does the operating system change the commands?** It does not. The three project commands are the same on Windows as on macOS and Linux.

**Which editor?** That is up to the developer. Visual Studio and Rider are two IDEs in which the project can be opened.

**Which packages?** The quickstart server needs both of these NuGet packages, added after the project exists. `ModelContextProtocol` is the MCP SDK, and `Microsoft.Extensions.Hosting` is .NET Hosting:

```bash
dotnet add package ModelContextProtocol
dotnet add package Microsoft.Extensions.Hosting
```

**May logs go to standard output?** The transport decides. An HTTP-based server can log to stdout, since that has no effect on its HTTP responses. A STDIO-based server, which is what the quickstart builds, must never write there, because doing so corrupts its JSON-RPC messages and breaks the server.